To surprise and delight users at the first reveal of a UI, the frontend prompt guide from Anthropic's AWS re:Invent 2025 demo asks Claude to put special care into an orchestrated page-load animation. Micro-interactions should run throughout the interface too, built with three tools: modern CSS animations, transitions and the Web Animations API. The instruction is the `<use_animations>` block of `prompts/FRONTEND_AESTHETICS_GUIDE.md`, in the archived repository `anthropics/riv2025-long-horizon-coding-agent-demo`.